**Q: Why does the legal-clinic plugin want my local court rules?**

They feed `/draft`, the plugin's command for first drafts of clinic documents. During the cold-start interview, the one-time setup that a supervising professor runs for the legal-clinic plugin in anthropics/claude-for-legal, Claude is told to ask for filing guides and local court rules. That covers anything telling students how to format a caption, where to file, or what the local judge wants. From these documents the skill takes caption format, service requirements and local motion practice quirks, and `/draft` applies them. The aim is for first drafts to be jurisdictionally correct from the start, though every output of the plugin remains a draft for student analysis and attorney review.